A shared customer or connection with a prospect, when one exists, goes in the "Warm path" column. The dated, one-sentence signal that triggers the approach belongs under "Why now", and its origin, linked where a link exists, under "Signal source". An email address, a phone number or the way to find one is entered in "Contact route". These definitions apply to the XLSX prospect list described in the output template of lead-finder, a skill in Anthropic's Small Business plugin.